Claude Code's permission modes come as a set of six: Manual, Accept edits, Plan, Auto, Don't ask, and Bypass permissions. A permission mode determines which actions Claude runs freely and which ones need the user's sign-off. Every one of the six places that dividing line somewhere different, so choosing a mode means choosing where the line sits.